Picture an internal API behind your firewall, fronted by a private MCP server, that a Claude Managed Agents agent needs to call. An MCP tunnel is one way to reach it. If the session runs in a self-hosted sandbox, there is another: have your environment worker, the process that executes tool calls on your infrastructure, expose that server's tools itself. The same approach works for any tools of your own. This capability, in beta with the rest of self-hosting, is called custom tools in self-hosted sandboxes.